Priyanka runs a two-person startup that sells scheduling software, and she wants Claude to answer questions using live information from the outside services her company depends on. She has spent a week writing glue code between her backend and one of those services, and several more remain on her list.

Model Context Protocol (MCP) fits her problem. MCP is a communication layer that supplies Claude with context and tools without making the developer write that tedious integration code. Instead of building every tool function herself, Priyanka connects her backend to specialized servers, called MCP Servers, that do the heavy lifting. Her backend takes the role of MCP Client, the side that connects to those servers. Each MCP Server sits in front of an outside service and offers ready-made tools, so the context and tools Claude needs arrive through MCP instead of through her own hand-written functions.